**Zoom Video SDK for Web lifecycle**

The lifecycle of the Zoom Video SDK for Web is a strict sequence of five steps, and the Zoom plugin for Claude warns that violating it causes silent failures. The steps are, in order: create the client, initialize it, join the session, get the media stream, and start media. Initialization takes options such as `{ patchJsMedia: true }`.

```
1. Create client:     client = ZoomVideo.createClient()
2. Initialize:        await client.init('en-US', 'Global', options)
3. Join session:      await client.join(topic, signature, userName, password)
4. Get stream:        stream = client.getMediaStream()  ← ONLY AFTER JOIN
5. Start media:       await stream.startVideo() / await stream.startAudio()
```